**Turning Hugging Face training code into a federated job**

Training code that already uses the TRL `SFTTrainer` or the Hugging Face Transformers `Trainer` can be converted into a federated job for NVIDIA FLARE (NVFLARE). The method named for this conversion has three parts, which are the patch call shown below, local validation, and job export.

```python
flare.patch(trainer)
```

In the NVIDIA FLARE plugin for Claude, the skill that performs this conversion is `nvflare-convert-huggingface`.